**"Risk work is comparative" (Research Desk rubric, criterion 3)**

"Risk work is comparative" is the third criterion of the outcome rubric that grades filing analyst agents in the Research Desk, Anthropic's sample workshop on SEC filings in anthropics/cwc-workshops. It covers two fields of the analyst's JSON scorecard. The entries in `top_risks` must reflect Item 1A of the filing being analyzed. The content of `risk_factor_changes` must describe genuine differences versus the prior year's filing, or state that nothing material changed. Generic boilerplate does not satisfy the criterion.